The number of tool rounds in a conversation is not fixed in advance: a model such as `Model.CLAUDE_OPUS_5_6` may respond to tool results with new tool requests. A Java application that manages tools itself therefore sends beta requests repeatedly. With the Anthropic Java SDK it reuses one builder, adds each turn to it, and produces fresh parameters for every call with `build()`. It stops once this test on the latest `BetaMessage` is false:

```java
response.stopReason().map(BetaStopReason.TOOL_USE::equals).orElse(false)
```

The reused object is a beta `MessageCreateParams.Builder`.